# How to match your model ID to your AWS region in Claude Code on Amazon Bedrock

Amazon Bedrock has to recognize the model ID that Claude Code sends in the region you use. When it doesn't, Claude Code reports a 400 error and puts the rejected ID in parentheses:

```text
API Error (us.anthropic.claude-sonnet-4-6): 400 The provided model identifier is invalid. Try /model to switch to us.anthropic.claude-sonnet-4-5-20250929-v1:0.
```

Here the unrecognized ID is `us.anthropic.claude-sonnet-4-6`. Work through these steps to correct it.

**1. List what the region offers.** Run this in your shell, substituting your region. Your AWS identity needs the `bedrock:ListInferenceProfiles` permission for it to work.

```bash
aws bedrock list-inference-profiles --region your-region
```

**2. Swap in a listed ID.** Replace the invalid ID with one from the output, either in the place where you set the model or in your pinned model variables.

**3. Reconsider the region if needed.** The same listing command is the availability check for region issues in general. Point `AWS_REGION` at a supported region, such as `us-east-1`:

```bash
export AWS_REGION=us-east-1
```

Inference profiles are also worth considering when you want cross-region access.

**4. Handle the throughput error separately.** The message "on-demand throughput isn't supported" is a different failure from an unrecognized identifier. Resolve it by giving the model as an inference profile ID.